Key lines on a cash flow statement should trace back to another place in the model. Net income and stock-based compensation trace to the income statement, ending cash to the balance sheet, and depreciation and amortization to its own schedule. Movements in receivables, inventory and payables trace to the working capital schedule, while capital expenditure traces to the DA schedule. Closing cash must also agree between the monthly and annual views. The 3-statement-model skill in anthropics/financial-services groups these ties as its cash flow integrity checks.